**Worked example: the order of events in a Markifact GA4 audit**

Suppose an analyst looks after a Google Analytics 4 (GA4) property and wants to review it while working in Claude. The Claude plugin marketplace lists a plugin for this job, GA4 Audit by Markifact. Its listing describes the work as checking, scoring and fixing, with the user's approval placed ahead of any fix. Applied to the analyst's case, the description reads as follows.

*Checking.* The plugin audits the analyst's GA4 property from inside Claude. By the listing's count, it runs 58 checks.

*Scoring.* Every check is marked with one of three results. A check comes back as Pass, as Evaluate or as Fail, so the analyst has a separate score for each of the 58.

*Approval.* The analyst's decision comes next. The listing says that the plugin "fixes what it can after your approval", which puts the analyst's consent before the repair.

*Fixing.* Once the analyst approves, the plugin makes the fixes that are within its reach. The phrase "what it can" limits the claim, because the listing does not promise a fix for every problem that the checks turn up.

Two conditions therefore govern a fix in this example. The problem has to be one that Markifact's plugin is able to fix, and the analyst has to have approved. The count of checks, the three scores and the approval step are all claims made in the plugin's marketplace listing.